Several probes on a pipetting robot worked during one run, and the log lists their pickups and deliveries as separate lines. A programmer supporting the lab must decide which pickup goes with which delivery before writing standardized records.

The field classification guide in the instrument-data-to-allotrope skill (Bio-Research plugin, anthropics/knowledge-work-plugins) sets out pairing logic for liquid handlers, because one measurement in the Allotrope Simple Model (ASM) stands for a complete transfer, meaning an aspirate (drawing liquid up) together with its dispense (releasing it). The five steps are:

1. Match aspirate and dispense operations by probe number.
2. Create one measurement per matched pair.
3. Use `source_*` fields for the aspirate location.
4. Use `destination_*` fields for the dispense location.
5. Include both `aspiration volume` and `transfer volume`.

Probe number is the key the programmer joins on, and every resulting record carries both volumes.